**Crisis support resources in Claude**

Claude sometimes displays crisis support resources, either in a banner or within its responses. Their purpose is to connect a person with people who specialize in helping during difficult moments and with tools for staying safe. The resources come in two kinds. The first is crisis helplines, where a person talks to someone trained by phone, text, or chat at any time of day. The second is a digital safety plan, a short and personal plan that someone makes to get through moments when thoughts of suicide or self-harm come up.

The banner may appear when a conversation touches on topics that could relate to emotional distress, suicidal thoughts, or self-harm. A separate detection system surfaces it, so the banner does not come from Claude directly.

Seeing the banner creates no obligation. The user decides whether to use the resources, and that decision carries no consequences for the account. Someone who finds the banner irrelevant to their situation can dismiss it. Anthropic's stated preference is to offer support when it is not needed rather than miss a chance to help someone who could use it.

A crisis helpline is a free service staffed by trained personnel who provide support during tough times. The responder could be a volunteer, a counselor, or an individual who has been through similar situations. Helplines are usually reachable through several channels, often phone, text, and/or online chat. Most of them operate around the clock, every day of the year.

Medical emergencies, active injuries, and immediate physical danger call for emergency services or the nearest emergency room instead.